**Keep or revert, guided by the drop count**

Make a single change to the harness, measure the drop count, and decide whether the change stays or is rolled back; then repeat. That cycle is how a Claude API project works through preserved-thinking breaks, the cases where edited history invalidates replayed `thinking` blocks on models like Claude Fable 5.1 or Claude Haiku 5.5. It applies to projects that have an eval, and the `/claude-api` subcommand providing the loop is `hillclimb`.